`events.list(&session.id).auto_pager()` reads the event history of a Claude Managed Agents (beta) session in the Rust SDK. The `events` value comes from `client.beta().sessions().events()`. A client needs this call after reconnecting, because a newly opened stream delivers only later events and does not replay what happened while the connection was down.

```rust
let events = client.beta().sessions().events();
let history = events.list(&session.id).auto_pager();
```

The history can include events that the client has handled before, so it skips those by event ID.